**MCP tunnels deployment: the two sides**

An MCP tunnels deployment on Claude Platform (research preview) is split between the Claude Console and your own network. The Console side consists of four tasks: creating the tunnel, registering your CA (certificate authority) certificate, retrieving the tunnel token, and attaching the upstream MCP servers to an agent. The network side is the tunnel stack, the software you run in your environment and deploy with either Helm or Docker Compose.